**Writing and reading memories in a Claude API beta memory store**

Saving a new memory through the Claude API beta means naming the memory store that will hold it: `POST /v1/memory_stores/{memory_store_id}/memories`. Sending `GET` to that path instead lists the store's memories. One memory is reached at `/v1/memory_stores/{memory_store_id}/memories/{memory_id}`, which includes both the store's ID and the memory's ID. At that address, `GET` fetches the memory and `POST` updates it. The four operations are titled Create a Memory, List Memories, Retrieve a Memory and Update a Memory.